**Deal, opportunity and account in Claude Tag**

In Claude Tag's deal-state use case for Slack, two terms name the records that Claude pulls. A deal, also called an opportunity, is a sales prospect tracked in a CRM like Salesforce or HubSpot. An account is a customer record. Claude Tag brings the state of both kinds of record into the Slack channel where a sales or customer-success team discusses them, using the channel's Go-to-market connection.